Writing tests for a "run it twice" scenario, a QA engineer at a ferry operator needs the expected status for each repeated step of a Slack provisioning script.

The script uses the Claude Tag API (beta, Claude Enterprise organizations only). Apart from creating a Bundle, which produces a second Bundle when repeated, a repeated change leaves the resource as the first request left it. The statuses differ by step:

| Repeated step | Response |
| --- | --- |
| Attach a Bundle | `200` with the existing Bundle target |
| Add the same credential | `409`, `credential_already_exists` |
| Add the same domain entry | `409`, `domain_already_exists` |

Neither `409` case adds a duplicate, so the tests can count those two codes as "already done". They should assert on the code as well as the status, because `409` is also the conflict error that an overlapping change can cause.